**Troubleshooting: artifact activity counts do not match what people did**

*Applies to the Claude Compliance API, `GET /v1/compliance/activities`.*

**There are fewer `claude_artifact_published` records than saves.** For an artifact created outside a chat, this type is recorded when the artifact is saved. That includes saves of private artifacts and, for some artifacts, edits to stored content that make no new version. Such edits, and automatic saves made while a person keeps editing, may be recorded periodically for that person instead of once per save. For an artifact created in a chat, the type marks the action that made a new version publicly viewable.

**An artifact left a folder with no `claude_artifact_moved` record.** Ordinary moves into, out of or between folders are recorded, whoever made them and whether or not a folder is shared. A departure that is part of another event, for example the artifact's own deletion or an account's erasure, might not be recorded as a move.

**The feed shows a send that the partner application never received.** A partner is a third-party application listed in Claude's connector directory. `claude_artifact_sent_to_partner` means a member used "Send to …" and an exported file was made available over a temporary link. One activity is written per send, in the artifact owner's organization with the sender as actor, even if the partner never fetched the file. The partner's import is outside the record, and the file's name and contents are not recorded.

**A request for a partner copy is missing.** `claude_artifact_partner_send_requested` covers a member using "Send to" to ask Claude to make a copy in a partner application, whether or not Claude made it. The member's Claude app reports these requests, and some may not be recorded.